Zero data retention (ZDR) on Claude Models on Google Cloud (Google managed) can apply to every Google Cloud project that is linked to your company. That includes projects that you or Anthropic link after you accept the Platform Zero Data Retention terms. ZDR might also reach models that your terms don't cover, and a project's own data retention setting in Google Cloud might not prevent it. You can't undo ZDR on this platform, and your Anthropic account team might not be able to reverse it either.